**Which science benchmark makes the model write code?**

*I'm a computational biologist, and multiple-choice tests don't tell me much about that. How would the code even be graded?*

Look at SciCode. The Claude Academy course AI Fluency for Scientists (beta) presents it as the benchmark, or standard test for AI models, that measures writing research code. The model has to write code that solves 80 research problems taken from 16 fields. Grading happens by execution: the model's code is run against tests written by scientists. Keep the usual caution in mind, since a SciCode score tells you only about what SciCode tests.